**So the "ensemble view" in Anthropic's Bio-Research plugin means I'm choosing a family of related projects, not a single plan. Correct?**

Correct. Phase 3, The Ensemble View, of the Adversity Response Planning skill says you pick an ensemble of possible projects that share core elements. Its template reads:

```
Core Theme: [What stays constant]

Path 1: [Original plan]
Path 2: [If assumption A fails]
Path 3: [If technical barrier B encountered]
Path 4: [If scooped on C]

All paths lead to impactful results, just different ones
```

Under this reframing, the skill says, a researcher hit by adversity is not failing but is discovering which path in the ensemble they are actually on.